The founder of a small fitness studio chain notices that her emails sound like one company and her Instagram posts sound like another. She wonders whether the personality is supposed to change from place to place. The guideline template in Tribe AI's Brand Voice plugin for Claude Cowork says it is not: "Voice is constant — it doesn't change by channel or audience." The template captures that voice in a two-column table titled "We Are / We Are Not", which it calls the foundational brand identity anchor. Each row pairs a voice attribute and its brief description with a counterpart that says what to avoid:

```
| We Are | We Are Not |
|---|---|
| **[Attribute 1]** — [brief description] | **[Counter 1]** — [what to avoid] |
```

The same rows apply to her emails and her posts alike.